**Q: Anthropic's small-business plugin has a Canva skill. What endpoint and credentials does it work with?**

The canva-creator skill, part of the small-business plugin in the GitHub repository anthropics/knowledge-work-plugins, includes a Canva Connect API reference. It gives the base URL as `https://api.canva.com/rest/v1`. Requests authenticate with a Bearer token obtained through OAuth 2.0.

The reference lists five scopes, the permissions attached to the token:

- `design:content:read`
- `design:content:write`
- `asset:read`
- `asset:write`
- `brandtemplate:content:read`, which is Enterprise only

If a scope is missing or the account is on the wrong tier, the error code is `PERMISSION_DENIED`. The reference's advice is to check the tier and ask the user to reconnect Canva with the correct scopes.